Setting an environment variable looked like the tidiest way to hand each pet-grooming salon's token to a booking bot, so the developer chose `ANTHROPIC_AUTH_TOKEN`. The hosts may also have the company's `ANTHROPIC_API_KEY` set.

That combination defeats the purpose of the token. Under Linked billing, part of the Claude Platform OAuth beta, a salon's OAuth access token can bill only that salon. An Anthropic SDK client that reads the token from `ANTHROPIC_AUTH_TOKEN` sends the API key in its place when the key is set, and the request then isn't limited to the salon.

The safer design passes the salon's access token as the client's authentication token when the SDK client is built. A client built that way sends only the token, so a stray key stays off the request. `ANTHROPIC_API_KEY` should still be unset wherever a customer's token is in use.